An operator who may still need to return self-hosted Claude Managed Agents to 0.18.0 or an earlier release should act before any agent begins a dynamic workflow. Those releases reject the database after a single run has started, and a run that fails has the same effect as one that succeeds. Rejection rules out a redeploy of the old release, the rollback method that keeps every record. To block that first run, give `workflows.enabled` the value `false` now.